Credentials for the inference provider and for MCP servers, such as API keys, bearer tokens, and secrets, aren't stored by Anthropic in an Enterprise Admin Console deployment of Claude Desktop. The one exception is the client secret of a Google Desktop-app OAuth client, which Google doesn't treat as confidential. Administrators can enter one for Google sign-in to the provider or for a managed MCP server that signs in with Google. Every other credential should stay on users' devices, and the console refuses to save any other credential that it recognizes.